**Q: My understanding is that Claude for Manufacturing can't post into Teams at all, even if an admin turns on write access for Microsoft 365. Is that right?**

That matches the plugin's binding rule, which gives Teams no write path at all. The rule lives in `artifact-style.md` and reads:

> **Microsoft 365 is read-only by default.** Write access is an admin opt-in and Teams has no write path at all. No skill may assume it can post a message or write a file back into M365.

So Microsoft 365 starts out read-only, an admin can opt in to write access, and Teams is excluded entirely. Every skill in Claude for Manufacturing is barred from assuming that it can post a message or write a file back into M365.